The zoom-meeting-sdk-windows skill in the partner-built Zoom plugin (anthropics/knowledge-work-plugins) provides five media examples for the Zoom Windows Meeting SDK in `examples/`:

- `raw-video-capture.md`: YUV420 video capture, recording versus streaming, and permissions.
- `share-raw-data-capture.md`: YUV420 frames from shared screen content.
- `send-raw-data.md`: custom video, audio or share sent through a virtual camera, mic or share.
- `local-recording.md`: local MP4 recording, the permission flow and encoder monitoring.
- `custom-ui-video-rendering.md`: Custom UI with an active speaker plus gallery layout.